Claude Fable 5 should be given harder work than users usually hand to AI, Anthropic recommends in its July 16, 2026 guide to Claude Cowork. That includes messy or unclear work and jobs that could take hours or days. The suggested method is to pick an outcome the user is responsible for, say how it would be judged, and let Claude propose the steps. Anthropic pairs this with advice on where to begin: start with work the user knows how to verify, such as a first draft of the team's plan for next quarter, and delegate bigger jobs as results prove reliable.